Marguerite runs a logistics division and often gets reports that open with three paragraphs of background. She has a few minutes between meetings and frequently stops reading before the author says what was concluded.

The executive-briefing skill in Anthropic's claude-agent-sdk-demos repository is written for readers in her position. It is part of the repository's research agent and turns research findings into executive-ready briefings. The skill builds every briefing on the BLUF principle, which stands for Bottom Line Up Front. Its instruction reads: "Start with the conclusion. Executives are busy - lead with what matters."

The reason given is the reader's limited time. A briefing written this way for Marguerite opens with the conclusion of the research, and the supporting findings come after it. If she reads only the opening lines, she has already seen what matters most.